Because he set up the vendor's Claude-based spreadsheet assistant, a developer at a ski resort operator is handed the job of applying to Anthropic. He is the admin of the company's main organization, but a colleague runs a second one that was linked earlier.

That gap matters. To apply from a vendor's link for zero data retention or Enterprise Frontier Safeguards (EFS, in beta), the applicant needs the Organization Admin role in the company's Claude API organization and also in each organization already linked to it in the Verification Portal, Anthropic's site for applying to programs. The sign-in must use a work email address on the company's domain, and an individual account can't apply. The application is meant for established organizations that Anthropic can verify from public records. Anthropic reviews each one, which can take several weeks.